**A hotkey setting that seems to do nothing**

Editors at a video studio want no keyboard combination tied to Claude, so their IT contractor, Olek, entered `false` for the hotkey. The built-in one still fires.

In Claude Desktop on third-party (3P) deployments, `quickEntryDefaultShortcut` (since 3.1623.0) sets the default shortcut for opening Quick Entry. Claude ignores a value that it doesn't accept, as if the key were unset. No shortcut requires the string `off`, not `false`:

```json
{ "quickEntryDefaultShortcut": "off" }
```

Two other forms work. One is `double-tap-option`, on macOS only. The other pairs `Ctrl`, `Cmd` or `Super` with `Alt` or `Shift`, plus one key other than `Insert`, `Capslock` or `F5`. Names are case-sensitive. Other apps don't receive the shortcut while Claude runs, so any combination Olek picks should be one the editors don't need elsewhere. The value affects only users who haven't set their own in Settings.